**Reading a vault's fields after an update**

After a successful change to a Managed Agents vault (a beta credential store for agents), the Claude API answers `POST /v1/vaults/{vault_id}` with status 200 and a body describing the vault. In Anthropic's example, that body includes an `id` of `vlt_011CZkZDLs7fYzm1hXNPeRjv`, the `display_name` and `metadata`, the timestamps `created_at` and `updated_at`, an `archived_at` of null, and a `type` of `"vault"`. The object that Update a Vault returns in this way is named `BetaManagedAgentsVault`.